**Q: How do I turn the Bitmap from a Zoom Video SDK wrapper into something WPF can show?**

The Zoom plugin's UI Integration Guide for Zoom Video SDK Windows, in Anthropic's knowledge-work-plugins repository, does it with `ConvertBitmapToBitmapSource` in the WPF version of `ZoomSDKInterop.cs`. A null bitmap returns null. Any other bitmap is saved as PNG into a `MemoryStream`, the stream's `Position` is reset to 0, and a `BitmapImage` loads it between `BeginInit()` and `EndInit()` with `CacheOption` set to `BitmapCacheOption.OnLoad`. `Freeze()` then makes the result thread-safe for WPF.

```csharp
private BitmapSource ConvertBitmapToBitmapSource(Bitmap bitmap) {
    if (bitmap == null) return null;

    using (var memory = new MemoryStream()) {
        bitmap.Save(memory, System.Drawing.Imaging.ImageFormat.Png);
        memory.Position = 0;

        var bitmapImage = new BitmapImage();
        bitmapImage.BeginInit();
        bitmapImage.StreamSource = memory;
        bitmapImage.CacheOption = BitmapCacheOption.OnLoad;
        bitmapImage.EndInit();
        bitmapImage.Freeze();  // Make thread-safe for WPF

        return bitmapImage;
    }
}
```